**Incident review: a translation queue that drained too fast**

*What happened.* In mid-September 2025, a localization company restarted its Claude Sonnet 4 workers after a weekend pause. All of the queued jobs reached the Claude API within minutes, and a share of them failed with HTTP 429 and the error type `rate_limit_error`.

*First theory.* The on-call engineer assumed that the account had missed a capacity increase. Anthropic had raised Claude API rate limits for Claude Sonnet 4 on July 17, 2025 and for Claude Opus 4 a week later, on July 24. Customers with usage tier 1–4 rate limits received both increases immediately, with nothing to request. The company was in that group, so it already had the higher limits. A third increase, on August 26, covered the model's 1M token context window, which these short jobs did not use.

*Better theory.* An August 11, 2025 release note described acceleration limits: after a sharp increase in API usage, some customers might receive a 429 `rate_limit_error`. Comparable situations had earlier surfaced as a 529 `overloaded_error`. The company's surge alert still watched for 529 alone, which explained why it never fired.

*Evidence used.* The rate limit charts, added to the Console's Usage page on September 5, 2025, displayed rate limit usage and caching rates over time, and the team compared them with the restart. Individual failures were traceable because the workers stored error bodies. Since August 19, 2025, those bodies had carried the request ID, which the `request-id` header continued to supply as well.

*Actions.* The team widened the alert to cover both status codes and changed the restart script to release queued jobs gradually.